**Q: Git is broken in my Claude Desktop SSH session: "Read-only file system" on `index.lock`. I opened the session in a subfolder of the repo, if that matters.**

It does matter. On a Linux host where your organization's policy sandbox runs, Git commands fail in a session that was opened in a subfolder, with a message like this:

```text
Unable to create '<path>/.git/index.lock': Read-only file system
```

Start a new session at the top of the repository.

Two similar-looking problems are separate cases. One is an `allowedWorkspaceFolders` entry whose `mode` is `ro`, which concerns read-only folders on the remote host. The other is a message containing `unable to unlink old`, which falls under Claude Code's sandbox troubleshooting.